**Q: Rust SDK, Managed Agents session threads. How do I create or delete one?**

The threads accessor offers neither operation. In the Anthropic Rust SDK, the beta accessor `client.beta().sessions().threads()` has only three methods, with no `create`, `update` or `delete`:

- `retrieve(ThreadRetrieveParams)` calls `GET /v1/sessions/{session_id}/threads/{thread_id}`.
- `list(ThreadListParams)` calls `GET /v1/sessions/{session_id}/threads`.
- `archive(ThreadArchiveParams)` calls `POST /v1/sessions/{session_id}/threads/{thread_id}/archive`.

Awaiting `retrieve` or `archive` returns a `BetaManagedAgentsSessionThread`, and awaiting `list` returns `Page<BetaManagedAgentsSessionThread>`. You can therefore read a session's threads and archive one of them through this accessor.